**Moving a tool-heavy pipeline from live Claude calls to batches. Which of Anthropic's hosted tools do I lose?**

None of them. Server tools, the ones run on the server side as part of a request, all work in requests submitted through the Message Batches API. The full list is web search, web fetch, code execution, MCP connectors, advisor, and tool search. The batch worker drives them with the same server-side agentic loop that the synchronous Messages API uses. Two behaviors are worth knowing before you migrate: a batch result can come back with `stop_reason: "pause_turn"`, meaning the turn is unfinished and must be continued, and `web_search` is throttled per organization in batches, with automatic retries.